`chart.update('none')` is the call that ends the `updateChart` function in the build-dashboard skill, which belongs to the data plugin in Anthropic's anthropics/knowledge-work-plugins repository. `updateChart` replaces a Chart.js chart's labels and data when a filter changes, and this last call redraws the chart. Passing the `'none'` mode disables animation, so the update is instant. The skill's code comments the line accordingly:

```javascript
chart.update('none'); // 'none' disables animation for instant update
```